**When the tool runner stops at a `pause_turn`**

A message with the stop reason `pause_turn` normally keeps the Anthropic Python SDK tool runner going, because the runner returns the turn to the server for resumption. A loop over `client.beta.messages.tool_runner()` can still end on such a message. This happens when the client carries middleware that resumes turns automatically and the paused turn has hit that middleware's limits. The middleware in question is `BetaAutoResumeMiddleware`.